A Pro, Max or Ultra subscriber, or a Team or Enterprise plan owner, who has a problem with Claude reaches the human Product Support team by way of Fin, the AI support bot, which forwards issues needing further investigation or the team's input. The conversation with Fin begins by clicking "Send us a message," then "Accept," then choosing an issue and supplying any details requested. All of this happens in the support messenger, which a logged-in user opens from their initials or name in Claude's lower left corner by choosing "Help" followed by "Get help."